**Version 1.19.0 of the Anthropic Go SDK**

Version 1.19.0 of the Anthropic Go SDK (`anthropic-sdk-go`), released on 2025-11-24, added support for five things at once. They were the Claude Opus 4.5 model, Effort, advanced tool use features, autocompaction, and Computer Use v5. A Go project on any earlier version of the SDK predates all five of these additions.